status.anthropic.com is the page to consult when Claude API requests keep returning 500 Internal Server Error (`api_error`). It is the second step. A 500 may come from a temporary Anthropic service issue, so the first response is to retry with exponential backoff, waiting longer each time. If the error is persistent and those retries don't clear it, check https://status.anthropic.com.